**Q: Did anyone at You.com say what changed once Claude was built into the product?**

Bryan McCann, You.com's CTO, did. In Anthropic's customer story on You.com, he spoke about the impact of integrating Claude across the platform's features, which include the Research Agent and a coding assistance feature for developers. His words were: "The reasoning, agentic capabilities, tool use, and overall answer quality for many users has increased so much." The statement is McCann's assessment rather than a measured result, it refers to "many users" rather than all of them, and it does not name a Claude model version.